**CSV encoding in tres-import-contacts**

tres-import-contacts, a skill in the TRES Finance plugin for Claude Code, reads CSV contact files with Python's built-in `csv` module and opens them with:

```python
encoding='utf-8-sig'
```

That encoding handles the BOM, or byte-order mark, which Excel adds when it saves a CSV. If the file is opened without it, the first header may come through as `\ufeffContact Name` and will not match the expected column name.